`chart-alerts` is one of the skills in the Better Stack plugin for Claude. It is a guide for creating and managing Better Stack chart alerts. Its description gives three kinds of request that should cause it to be loaded: a request to set up alerting, a request to create alerts on charts, and a request to configure monitoring thresholds.